Claude Platform on AWS has its own steps for reading Access Transparency events, the records of Anthropic personnel viewing covered content. Sign in to the Claude Console from the AWS Console with the Admin role, then turn on the **Compliance API** toggle on the Compliance page at https://platform.claude.com/data-controls/compliance. After that, read the Activity Feed. The IAM policy must allow `UpdateComplianceSettings` for the toggle and `ListComplianceActivities` for the feed. Both are part of the `AnthropicFullAccess` policy.